**Five React components for Zoom video and screen sharing**

Five components make up the rendering side of the Zoom Video SDK's official React package. Two deal with participant video: `VideoPlayerComponent` and its container, `VideoPlayerContainerComponent`. Three deal with screen sharing: `ScreenSharePlayerComponent`, its container `ScreenShareContainerComponent`, and `LocalScreenShareComponent`. A developer looking for their code finds all five under `src/components/`, while `src/index.ts` holds the main exports. The Zoom plugin in anthropics/knowledge-work-plugins documents this layout for the package, which is named `@zoom/videosdk-react`.